**The Compliance API answered my session list call with a 404 saying `Local sessions are not available.` Is that an outage?**

That message does not signal an outage. It means local sessions, the ones that run on users' machines, are not available to your parent organization. In that case all three local session endpoints of this Claude Enterprise API return the same 404: the list at `/v1/compliance/apps/sessions/local`, the single-session metadata endpoint, and the `/messages` transcript endpoint.

Temporary trouble uses a different status. While session listings or captured content are temporarily unavailable, the endpoints return 503. Have your client separate the two cases, treating 404 with `Local sessions are not available.` as an availability matter for the parent organization and 503 as a temporary condition.